**`unavailable` vs. `previous_message_not_found` in Claude API cache diagnostics: what should I conclude from each?**

From both, conclude only that the server didn't compare your requests. Cache diagnostics, the opt-in feature that checks one request against the previous one on platforms that support it, returns these values when no comparison took place, so neither identifies a cache invalidator. For `previous_message_not_found` there are three typical causes worth checking. The earlier request may have been sent without the `diagnostics` object, which must be on every request. It may have run in a different workspace. Or it may be too old. Make sure each call includes the object and passes the preceding response's `id` as `previous_message_id`.